Fields of an `agent_with_overrides` object, the per-session override in Claude Managed Agents, are either inherited or replaced, never merged. An omitted field takes its value from the referenced agent version. A field given a value replaces the agent's value entirely. For `tools`, granting one more tool therefore means listing the new tool together with every existing tool the session still needs. In this Python example, `existing_tools` and `extra_tool` hold tool definitions:

```python
session = client.beta.sessions.create(
    agent={
        "type": "agent_with_overrides",
        "id": agent.id,
        "tools": existing_tools + [extra_tool],
    },
    environment_id=environment_id,
)
```

The model, system prompt, MCP servers and skills are inherited here.